**How to write a script for the Fusion connector**

The CAD adapter reference in the Claude for Manufacturing plugin lists behaviors observed on the live Fusion connector, meaning the tools `fusion_mcp_read` and `fusion_mcp_execute` with the script feature type. Each behavior has produced a wrong answer or a lost call, and the reference says to read them before the first call. These steps follow from that list.

1. **Confirm that Fusion is open with the document active.** The connector has no file-only path.

2. **Put the code inside `run(context)`.** Top-level code fails.

3. **Leave out any call to `run()`.** The tool makes that call itself. A script that also calls `run()` at the bottom executes twice, and any write in it happens twice.

4. **Print every value you need back.** Return values are discarded, and `print()` is the only output channel.

5. **Set `readOnly: true` on every inspection call.** The flag is enforced server-side and belongs on calls that list bodies, read parameters or read a toolpath.

6. **Write scripts for readings that have no command.** The connector offers no read command for parameters, regeneration health or physical properties, so each is a `readOnly: true` script. The parametric check reads `userParameters` and what drives each feature. Mass, volume and bounding box come from the body's `physicalProperties`.

7. **Keep each call under about 25 seconds.** Long work is split across calls, and toolpath generation is polled across calls. If a call hits the 60-second device timeout, it was not delivered; the timeout does not mean that it ran silently.